Files that an agent wrote to `/workspace` are still there when a user returns after an hour's break, even though the session's pod has stopped. On a Kubernetes cluster running Claude Managed Agents (beta) through the `cma-sandboxes` Helm chart, the volume is kept until the session ends, and the new message brings up a pod on it. Each message always goes to its own session's sandbox. The stop happens after 30 idle minutes by default, a period set by `sandbox.idleTimeout`.